In both setup subcommands for MCP tunnels on Claude Platform (research preview), `--cert-duration` has the same default: `2160h`, or 90 days. For `setup init` it is the validity period of the server certificate generated during provisioning. For `setup renew-cert` it is the validity period of the newly issued certificate. Stating the default explicitly looks like this:

```bash
docker compose run --rm setup renew-cert \
  --output dir:/path \
  --cert-duration 2160h
```